**Tool calls that arrive with no explanation**

Someone asks a coding agent to fix a bug, and the first thing on screen is a tool call, with no word on the approach. Claude Opus 5.6 can behave this way in agentic coding on the Claude API. Developers who want the plan stated up front, plus short notes as the work advances, can add the progress-update text to the system prompt:

```text
Before you start, tell the user in a sentence or two what you plan to do. While you work, give the user a short update alongside your next tool call whenever you start a major new part of the work, change your plan, or launch something slow.
```